**What's the dedupe pattern for Zoom RTMS start events?**

Keep a Map of active sessions keyed by `rtms_stream_id`, as the Zoom plugin's RTMS lifecycle document (anthropics/knowledge-work-plugins repository) shows. If a started event names a stream already in the Map, ignore it and return. Otherwise record the session first, then connect. The stop handler removes the entry.

```javascript
const activeSessions = new Map();

function handleRTMSStarted(payload) {
  const streamId = payload.rtms_stream_id;

  if (activeSessions.has(streamId)) {
    console.log('Already connected to this stream, ignoring');
    return;
  }

  activeSessions.set(streamId, {
    startTime: Date.now(),
    idValue: payload.meeting_uuid || payload.session_id
  });

  connectToRTMS(payload);
}

function handleRTMSStopped(payload) {
  const streamId = payload.rtms_stream_id;
  activeSessions.delete(streamId);
  // ... cleanup
}
```

The `set` call comes before `connectToRTMS(payload)`, so the stream is marked active before the connection begins.